Before proposed protocol surface for agents moves forward in the Model Context Protocol (MCP), it goes through prototypes and implementation feedback. The proofs of concept are kept narrow in scope, and they are built where they help show whether existing MCP primitives are enough, whether Tasks should evolve, or whether an Agents Extension should be introduced. This way of working is set out in the charter of the MCP Agents Interest Group.